Before an investment thesis can be created or updated, Claude needs to know which position it concerns. In the equity-research plugin of Anthropic's GitHub repository anthropics/financial-services, this is resolved in one of two ways. If the user has given a company ticker, Claude is told to use that ticker. If no ticker was given, the instruction is to ask the user which position to review. This rule is written into the `/thesis` slash command, defined in `plugins/vertical-plugins/equity-research/commands/thesis.md`.